# Recipe: Joining Phase Events to Their Labels in TypeScript

**Goal:** print a readable line each time a phase ends in a Claude Managed Agents (beta) dynamic workflow run. A phase is a stage that the workflow declares.

**The obstacle:** the label and the activity arrive in separate events. `workflow_run.created` delivers the run's `workflow_run_id` (prefixed `wrun_`), `name`, `description` and `phases`, and each entry in `phases` holds an `id`, a `name` and a `description`. The later `workflow_run.phase_started` event is nameless, with a payload of `workflow_run_id` and `workflow_run_phase_id`.

**The join:** store the list at creation, then use `workflow_run_phase_id` as the lookup key.

```typescript
type Phase = { id: string; name: string };
const labels = new Map<string, Map<string, string>>();

function onCreated(e: { workflow_run_id: string; phases: Phase[] }) {
  labels.set(e.workflow_run_id, new Map(e.phases.map((p): [string, string] => [p.id, p.name])));
}

function label(runId: string, phaseId: string): string {
  return labels.get(runId)?.get(phaseId) ?? phaseId;
}

function onPhaseEnded(e: {
  workflow_run_id: string;
  workflow_run_phase_id: string;
  phase_started_id: string;
}) {
  const text = label(e.workflow_run_id, e.workflow_run_phase_id);
  console.log(`${text} ended (start: ${e.phase_started_id})`);
}
```

**Why the `?? phaseId` fallback stays:** today `workflow_run_phase_id` always equals the `id` of a listed phase, but the API doesn't promise that every started phase is in the list. When the lookup misses, the raw id serves as the label.

**What the third field is for:** `workflow_run.phase_ended` repeats both fields of the start event and adds `phase_started_id`, the link from an ending back to its beginning. Pair ends with starts through that field and never by position in the list. The `phases` list can also be empty, in which case the map for that run has no entries.